**A colleague told me that HIPAA eligibility and zero data retention come with the same caveat for Claude's effort parameter. True?**

The two statuses are worded differently. Using `effort` on the Messages API endpoint `/v1/messages` is HIPAA eligible, and that status is given simply as "Eligible". The same usage is also eligible for zero data retention (ZDR), and it is the ZDR status that carries the caveat that restrictions apply to Covered Models.

Effort is the parameter that trades response thoroughness against token efficiency. In the Python SDK, a request of the kind these statuses describe looks like this:

```python
client = anthropic.Anthropic()

response = client.messages.create(
    model="claude-opus-5-6",
    max_tokens=4096,
    messages=[{"role": "user", "content": "Compare two caching strategies"}],
    output_config={"effort": "medium"},
)
```